**Q: If my MCP task runs past its `ttlMs`, will Claude Code give up on it? And do I even need that field if my tasks never expire?**

Claude Code doesn't drop a task because its `ttlMs` has passed. The field reports, in milliseconds from the task's creation, how long your MCP server keeps the task.

You should still send it. The MCP tasks extension requires three fields in the task object you return from `tools/call`: `createdAt`, `lastUpdatedAt`, and `ttlMs`. For a server that keeps tasks with no time limit, set `ttlMs` to `null`, which is allowed:

```json
{
  "resultType": "task",
  "taskId": "build-7f3a9c2e",
  "status": "working",
  "createdAt": "2026-10-22T14:03:07Z",
  "lastUpdatedAt": "2026-10-22T14:03:07Z",
  "ttlMs": null
}
```